# Briefing: Fixed String Values in the Claude Platform's Beta Organization Analytics API

Several types in the beta organization Analytics API on the Claude platform are closed sets of strings. This briefing covers five of them, for context window, cost, inference geography and sorting.

**Context window.** `BetaAnalyticsContextWindow` has exactly two values, `"0-200k"` and `"200k-1M"`. The `k` is lowercase and the `M` is uppercase.

**Cost type.** Two related types exist. `BetaAnalyticsCostType` is `"code_execution"`, `"tokens"` or `"web_search"`. `BetaAnalyticsGroupedCostType` repeats those three and adds a fourth, `"session_usage"`, which the ungrouped type does not have.

**Inference geography.** `BetaAnalyticsInferenceGeoFilter` takes `"global"`, `"not_available"` or `"us"`.

**Sort direction.** `BetaAnalyticsOrder` is either `"asc"` or `"desc"`, and it is the type here whose behavior depends on another parameter. The direction applies to `order_by`. When a request omits `order_by`, the direction applies to the endpoint's default sort field instead.

The default direction also varies. For the endpoint's sort column the default is `asc`. When `order_by` names a metric, the default becomes `desc`, which makes the result a top-N ranking. A caller who names a metric in `order_by` and wants ascending results therefore has to state `asc`, because leaving the direction unset in that case gives descending order. A caller who sorts by the endpoint's sort column gets ascending order without stating a direction.